**We keep agent credentials in vaults on the Claude API platform. Which activity types should I watch to follow a credential being added or retired?**

The Compliance API feed at `GET /v1/compliance/activities` has a type for each step. A vault is a workspace-scoped container holding credentials that agents use to access external tools, and its credentials generate these activities:

- `platform_vault_credential_created`: a credential was added to a vault.
- `platform_vault_credential_archived`: a vault credential was archived.
- `platform_vault_credential_deleted`: a vault credential was permanently deleted.

Archiving and deleting are distinct events, so watch both if you track retired credentials. Whole-vault events also affect credentials: `platform_vault_archived` means the vault's credentials were archived with it, and `platform_vault_deleted` means they were deleted with it.